# Two files came out of key generation: which one stays here?

Subtitle-timing agents at a film-localization shop run on self-hosted Claude Managed Agents. Before an upgrade, the operator plans to leave every key file next to the database dumps so nothing gets lost.

The backup key has two halves with different homes. Generate them with the `age` encryption tool (version 1.4.0 or later), but only if no backup key exists yet:

```bash
age-keygen -o cma-backup.agekey
age-keygen -y cma-backup.agekey > cma-backup.agepub
```

The second command derives the public key from the private one. `cma-backup.agepub`, the public key, stays in the current directory, where the backup command reads it to encrypt the dump. `cma-backup.agekey`, the private key, is stored apart from the backups. Keep it somewhere dependable, because a restore is impossible without it.